Remove a Telemetry Destination Workspace, the Claude API's beta `DELETE /v1/organizations/telemetry_destinations/{destination_id}/workspaces/{workspace_id}` endpoint, also works for archived workspaces. Archiving does not block removal: an archived workspace that appears on a telemetry destination's workspace list can be taken off it by passing its `wrkspc_...` ID in the path, the same way as for any other workspace on the list.